**Q: There are two similar-looking IAM sharing constraints in our Google Cloud org. Which one matters for Claude's EFS bucket?**

Whichever applies to the bucket's project, and both if both do. When you allow the accounts that Enterprise Frontier Safeguards (EFS, in beta) customer-owned storage needs, the two constraints call for different handling:

- `constraints/iam.managed.allowedPolicyMembers` lists single accounts. Add every required account: Anthropic's seven plus your project's Cloud Storage service agent.
- `constraints/iam.allowedPolicyMemberDomains` lists only whole organizations, so individual accounts can't go in it. On this project, either enforce the managed constraint with your own organization and those accounts and then override this one, or lift it while you apply the setup file and restore it.

After any policy edit, allow up to 15 minutes for it to take effect.